**Q: When Claude builds the weekly deal recap slide with S&P Global's funding-digest skill, what does it do first, and what tool makes the deck?**

Step 7 of the funding-digest skill, part of the S&P Global partner-built plugin in the anthropics/financial-services repository, tells Claude to read two files before creating anything: `/mnt/skills/public/pptx/SKILL.md` and `/mnt/skills/public/pptx/pptxgenjs.md`. Claude then builds the PowerPoint with `pptxgenjs`. The output is a single slide, not a multi-slide deck. The skill asks for that slide to be information-dense but visually clean, and it sums up the target as an "executive dashboard" rather than a "wall of text."